**Q: I suspect max effort is wasted money for clicking through UIs with Claude 4.6 models. Am I wrong?**

You're in line with Anthropic's guidance as of May 13, 2026. In the part of "Best practices for computer and browser use with Claude" covering Claude 4.6 models, Anthropic did not recommend max, the highest thinking effort level, for computer use. Its testing showed no accuracy benefit over high, while output token cost rose further.

Anthropic's explanation was that UI tasks are primarily perceptual rather than deeply logical, so the extra reasoning budget goes unused or leads to overthinking. It cautioned that this advice will change as models evolve. The same article did recommend max for Claude Opus 4.7 on highly challenging one-shot tasks.